An airline caterer accesses Claude through Claude Models on Google Cloud (Anthropic managed) and wants its meal-loading agent to execute scripts on its own servers. A developer goes looking for a ready-made program to install there, like the ones the `ant` CLI and the Python, TypeScript and Go SDKs ship.

On this platform, those prebuilt workers aren't used. A self-hosted environment in Claude Managed Agents (beta) is a work queue, and here you write the worker that serves it. Your worker calls the Environments Work endpoints directly and authenticates with Google Cloud credentials.

Grant the worker's Google Cloud identity `roles/claude.user` on the project. That single role contains every permission a worker needs. Because the worker runs the agent's tool calls locally, the developer must also keep its credentials somewhere those tool calls can't reach.